**Q: Naming a specific tool in `tool_choice` is rejected by Claude Fable 5.2. Can I fall back to `any` so that some tool still gets called?**

No. Both forcing modes, `any` and `tool`, return a 400 error on Claude Fable 5.2, even though Claude Opus 5 accepts the two of them.

Send `tool_choice` as `{type: "auto"}`, tell the model explicitly to call the tool, and mark your tools `strict: true`. JSON outputs are the other replacement. One exception applies: in an organization with customer-managed encryption keys, strict tool use and JSON outputs aren't available for Claude Fable 5.2. There you keep `auto` and the instruction, and validate the tool input in your own code.